Lucia owns two Claude-powered tools at a logistics firm. One is a lookup agent that finishes in three or four short text calls. The other is a damage-report chat in which drivers attach photos and documents over a long session. She has time to speed up only one of them by no longer resending history.

The feature in question is message threads, a Claude API beta (`message-threads-2026-08-12`) that keeps the conversation on the server so later calls carry only new messages. The Claude Cookbook recommends a thread for any long or heavy multi-turn conversation, which describes the damage-report chat. An agent whose tasks are a few calls of plain text has little payload for a thread to save, so the lookup agent would gain little.

Lucia adds `"thread": {"type": "create"}` to the chat's first request and continues it with `previous_message_id` afterwards.